**A warning about older servers that showed even for new ones**

Starting December 21, 2026, some third-party Claude Desktop deployments were due to see a notice that commands in chats and tasks may stop connecting to older servers. Having new servers did not prevent it. Two conditions triggered the notice, which version 19.39161.1 added on December 17, 2026: hosts were listed in `coworkEgressAllowedHosts`, and the deployment did not use the Admin Console. Administrators could suppress it up to its last day by giving the value `true` to `disableConfigDeprecationWarnings`.